A developer at an accounting firm has finished an add-on for colleagues who use Claude, and she wants her build pipeline to publish it under the firm's ownership. Afterward she needs a way to look the item up again.

In the Claude API, Create Plugin makes an organization-owned Plugin. One request creates both the Plugin and its first version, by uploading that version's files. A separate read call, Get Plugin, retrieves a Plugin by ID:

```
POST /v1/organizations/plugins
GET  /v1/organizations/plugins/{plugin_id}
```

Her pipeline therefore needs no extra step to add an initial version, since the `POST` already includes it. Any later lookup uses the `GET` call with the Plugin's ID in place of `{plugin_id}`. Both endpoints are part of the beta Organization API.